**Claude Platform on AWS mirrors the Claude API's fallback list, right?**

*I copied our twelve-model allowlist over without checking.*

Trim it to nine. On Claude Platform on AWS, client-side fallback (the SDK middleware that resends a refused request to the next model you've listed) is in beta on the Messages API for these models:

- Claude Fable 5.2, 5.1 and 5
- Claude Opus 5.6, 5.5 and 5
- Claude Sonnet 5.6 and 5.5
- Claude Haiku 5.5

The three entries to remove are the Claude Mythos models. Claude Mythos 5.2, 5.1 and 5 are supported for this feature on the Claude API, but none of them is on the list for Claude Platform on AWS.